**Is the rubric optional when defining an outcome, and must it be a file?**

*My description is already detailed, so I planned to skip the rubric. If I can't skip it, do I have to use a file?*

You can't leave it out. In Claude Managed Agents (beta), the `user.define_outcome` event, which states an outcome for the agent to produce, requires `rubric`. A file is only one of two accepted forms, though:

- Inline text has the shape `{type: "text", content}`, with the rubric written in `content`.
- A file reference has the shape `{type: "file", file_id}`.

The file form looks like this inside the event:

```json
"rubric": { "type": "file", "file_id": "file_01..." }
```

Either shape satisfies the requirement.